**Which keys do I remove to move everyone off the cloud provider?**

*We want all Claude Desktop users on Claude Enterprise, with no option to go back to Amazon Bedrock at sign-in. What comes out of the policy?*

Delete the keys that connect Claude to your cloud provider, for example those beginning with `inference` or `bootstrap`. Three more keys have to go:

* `disableDeploymentModeChooser`
* `deploymentMode`
* `deploymentOrganizationUuid`

If a bootstrap server supplies your settings, copy any keys you still want into the policy or profile itself. Check `allowedWorkspaceFolders` before copying it, because it limits which folders migrate. You also need to set `importThirdPartyHistoryIntoOrgUUID` to your organization ID.